**Taking sessions off the queue without the `ant` CLI**

A service written in Go, TypeScript, or Python can claim self-hosted Claude Managed Agents work (beta) itself, with no `ant beta:worker poll --on-work` process calling a script. The service receives every claimed session from the queue and then launches the sandbox for that session by whatever means it chooses. The component that does the polling and claiming is the SDK poller, created with `environments.NewWorkPoller()` in Go, `new WorkPoller()` in TypeScript, and `client.beta.environments.work.poller()` in Python.